**Retrieve Message Batch results (Claude API)**

Retrieve Message Batch results is a Claude API endpoint that streams the results of a Message Batch as a `.jsonl` file. It is called with `GET /v1/messages/batches/{message_batch_id}/results`, where `{message_batch_id}` identifies the batch. The trailing `/results` segment separates it from Retrieve a Message Batch, the endpoint on the shorter path that can be used to poll for completion.

```
GET /v1/messages/batches/{message_batch_id}/results
```